# Handoff note: you now own our Access Transparency log verifier

Here is what you need before the next scheduled run. The job checks the transparency log, a beta part of Access Transparency on Claude Platform, which Anthropic offers to eligible customers.

**Credentials.** No separate credential exists for the log. The job calls the Compliance API with the key and scope we already use for the Activity Feed. If you point the job at a newly enabled organization, every log endpoint answers `404` at first. The log comes into existence only when the first Access Transparency event after enablement is recorded.

**Which log is ours.** Each organization has a log to itself, an append-only, signed Merkle tree. Its name, called the origin, is `axt.anthropic.com/<your organization UUID>` and stays the same for the life of the organization. The log takes in `anthropic_access` and `cmek_preserve` events recorded after it was created.

**What each run checks.** A checkpoint is the signed statement Anthropic publishes as the log grows. The job asks two things of each new one:

1. Is it signed by a key on Anthropic's published key fingerprints list? That ties it to Anthropic's log.
2. Does a consistency proof link it to the checkpoint we saved last time? That shows the history we observed only gained entries.

Do not clear the saved checkpoint. Our protection against a rewritten history depends on the checkpoints we keep.

**Key rotation.** The verifier keys endpoint returns the public keys that sign checkpoints. In a planned rotation, a new key appears there before its first signature, and the older keys stay listed. Our stored checkpoints therefore still verify afterward.